**Pinning down what an entity means in company data**

To document a business entity such as a user or an account, a company-specific data skill should say what the entity is called, what it represents in the business, which table holds it, how to identify it, how it relates to other entities, and which standard exclusions apply (internal, test and so on). The matching field names are Entity Name, Definition, Primary Table, ID Field(s), Relationships and Common Filters. This list belongs to the Reference File Standards of data-context-extractor, in the data plugin of Anthropic's anthropics/knowledge-work-plugins repository.